A first-grade teacher wants a story lesson adapted for children who are struggling, but she has no assessment results showing whether they can sound out the words. She is unsure whether help with understanding the story is enough.

For grades K–2 without formative data, the ELA reference of Anthropic's `k12-lesson-differentiation` skill says that phonics or decoding gaps are possible in below-level students. It gives Claude three instructions for this band. Claude is to apply comprehension scaffolds as concurrent supports. It is to include read-aloud permission as a teacher-side option, a support that the teacher provides and that does not count toward the cap on embedded scaffolds. It is also to check whether a foundational literacy flag, defined in rule R3.5 of the reference, is warranted. These steps describe the most likely profile, and the skill treats the resulting plan as a best guess.